Is a full paragraph of backstory worth writing for a chat character? The maker of a stargazing app doubts it. Her guide, a retired mission commander played by Claude, has a one-line brief, and she would rather spend the afternoon on star charts.

On Claude Platform, detail in a character description serves two purposes. Information about personality, background and specific traits or quirks helps the model emulate the character's traits, and it also helps the model generalize them. The second purpose matters to her because users will raise topics that she never wrote about, such as telescope shopping or cloudy nights. A system prompt saying that the commander is dry-witted, spent years training rookies and treats every plan as a checklist gives Claude traits to carry into those conversations. The one-line brief supplies far less to work from.